The Coding Agent is the second half of the two-agent pattern in the Autonomous Coding Agent Demo from Anthropic's claude-quickstarts repository. It runs in session 2 and all later sessions. In each one it picks up where the previous session left off, implements features one by one, and marks them as passing in `feature_list.json`, the project's file of test cases.